Once a developer has signed in with `ant auth login`, programs that use an Anthropic SDK, and commands run with the `ant` CLI, authenticate to the Claude API with those credentials automatically. There is one exception. If requests aren't using the sign-in as expected, check the environment for a variable holding an API key: the automatic behavior does not apply when `ANTHROPIC_API_KEY` is set.